Renée runs internal tooling at a consultancy and gives each new project team its own group of Claude resources for Slack. When she provisions the latest team, her request fails even though it looks like every earlier one.

What changed is the organization's total. These groups are Bundles in the beta Claude Tag organization API, and an organization has a limit on how many it can have. Once the organization has reached the limit on Bundles, the API responds with HTTP status 400 and the error code `bundle_limit_exceeded`. The `details` value is a `BetaBundleLimitExceededErrorDetails` object whose one field is `error_code: "bundle_limit_exceeded"`.

Renée can tell this apart from `domain_limit_exceeded`, which concerns how many Bundle Domains a single Bundle holds. `bundle_limit_exceeded` is about the number of Bundles across the organization.